**Direct link to Claude's Android app?**

*I'm sending setup instructions to a few coworkers and would rather give them a URL than tell them to search. Is there one for the Claude Android app?*

There is. The Play Store listing for Claude for Android is at this address:

```
https://play.google.com/store/apps/details?id=com.anthropic.claude
```

Anyone who opens that link goes straight to the app's listing, and clicking "Install" there starts the download. It is an alternative to searching the Play Store for "Claude by Anthropic," so your coworkers can use either route. You may want to add a line saying that Claude for Android needs Android 8.0 Oreo or above.